**Why Windows has several folders of Claude Desktop data**

Stale copies can survive on Windows when Claude Desktop relocates its data, so looking in one folder is not enough. Microsoft Store installs use the package folder `%LOCALAPPDATA%\Packages\AnthropicPBC.Claude_fnn82j28hfe8t`, and installs from Anthropic's downloaded installer use `%LOCALAPPDATA%\Packages\Claude_pzs8sxrjxfjjc`. Inside the package folder, inspect `LocalCache\Roaming\Claude` and `LocalCache\Local\Claude-Data`. Also inspect `%APPDATA%\Claude` and `%LOCALAPPDATA%\Claude-Data` with the folders it contains. A Mac has a single path, `~/Library/Application Support/Claude`. These paths are the locations of the Claude Desktop data folder, used by the Code tab.